`cannot_remove_last_rbac_role` is an Admin API error code returned with a 400 status and found in the response's `error.details.error_code`. It reports that the request would leave the Claude Console organization without an admin. To get past it, make someone else an admin first, and then send the original request again.